**Q: I'm new to administering Claude Desktop on 3P. How does the web search connector get its API key, and does my script run on every single search?**

The key comes from `headersHelper`, a field on the `websearch` entry in `managedMcpServers`. It names a script whose job is to print the auth header to stdout as a JSON object. For the Exa provider, which uses the `x-api-key` header, the output has this form:

```json
{"x-api-key": "<your Exa API key>"}
```

The helper runs before each request, but its output is cached, so it doesn't execute for every search. The cache lasts for the time-to-live in `headersHelperTtlSec`, which defaults to 300 seconds. Within that window the app reuses the headers it already has.